To save time, the developer of a hotel housekeeping scheduler plans to open only the most severe flags on her agents and ignore the rest. Her reasoning is that a blocked attempt did no damage.

Risk detection in self-hosted Claude Managed Agents, the daily review of agent sessions by Claude, assigns a risk level according to what the agent did and how far it got:

- **High risk:** the agent did something risky, found a way to do it, or attempted to.
- **Medium risk:** the agent tried to do something risky but was blocked.

Medium-risk sessions should be reviewed too, so her plan needs changing. The email alert is tied to new high-risk sessions, which means she should make reading the medium-risk results a separate habit alongside the high-risk ones.